Marta administers two databases for a furniture manufacturer. One runs in SAP HANA Cloud, and the other is an older system on the company's own servers. She already works in Claude Code and wonders whether it can reach both without separate tooling for each.

SAP HANA CLI, a plugin listed in the Claude marketplace at claude.com/marketplace/plugins/sap-hana-cli, is built for this case. It integrates 150+ SAP HANA database tools directly into Claude Code through the Model Context Protocol (MCP), and it supports both SAP HANA Cloud and on-premise databases. The tools cover schema exploration, data import and export, performance monitoring, security auditing, backup management and developer tooling. Marta installs the plugin, configures her SAP HANA connection credentials, and then asks Claude in plain language, for example "What tables exist in my HANA database?"